`/workflows` and `/plugin` each received an interface addition in Claude Code 2.1.186 (June 22, 2026). The agent detail view of `/workflows` gained status filtering, which is triggered by pressing `f`. The Installed tab of `/plugin` gained a new section of its own, labeled "Skills".